**One worker or the whole namespace?**

Three services of a language-tutoring site share the EKS namespace `inference`. Only the lesson generator should call the Claude API, but a teammate suggests a wildcard so that nobody has to edit access settings later.

With Workload Identity Federation, a federation rule's `subject_prefix` is matched against the pod token's `sub` claim. Ending the value with `*` turns it into a prefix match:

```json
"subject_prefix": "system:serviceaccount:inference:*"
```

This version covers every Kubernetes service account in `inference`. It's appropriate only when all of them should map to the same Anthropic service account. That isn't true for this site, so the developer pins the exact `system:serviceaccount:<namespace>:<name>` value and leaves out the `*`. The lesson generator runs as `inference-worker`:

```json
"subject_prefix": "system:serviceaccount:inference:inference-worker"
```